**Finding the most recently created MCP tunnel**

The most recently created tunnel appears at the top of the list when an organization's MCP tunnels are fetched through the Anthropic Admin API, because results come back in order of creation time with the newest leading. Without a Workspace filter, the list spans the caller's whole organization, though it omits archived tunnels by default. The call with this behavior is List Tunnels, `GET /v1/organizations/tunnels`, which is deprecated in favor of the Claude API's `/v1/tunnels` and is scheduled for removal following a migration window.